Sending `user.interrupt` is the last of three recovery steps after a self-hosted Claude Managed Agents worker fails its claimed work item and leaves the session idle with `requires_action` and no call to answer. The problem is surfaced first, the worker host is fixed second, and the interrupt then re-queues the work. In TypeScript:

```ts
await client.beta.sessions.events.send(session.id, {
  events: [{ type: 'user.interrupt' }],
})
```

The failure is typically a memory-store mount error, logged only on the worker host.